**In most tools, archive is the undoable version of delete. Can I park a Claude Managed Agents vault over the holidays and restore it in January?**

No. In Claude Managed Agents, archiving is permanent on every resource, and there is no unarchive. Archiving an agent, environment, session, vault or credential makes it read-only, and archiving a memory store blocks writes.

For that reason `.archive()` is not a safe cleanup step. Don't call it as tidying on a session or on a production agent, environment, vault or memory store. If you need the vault again in January, leave it unarchived. Automation or a coding assistant working on these resources should archive or delete only when the user explicitly asks for it.